**Anthropic Java SDK 0.9.0**

Version 0.9.0 of the Anthropic Java SDK was released on 2025-03-25. It added a message accumulator helper to the client, along with an SSE exception type, where SSE stands for server-sent events. Convenience methods for some response headers were added too. The release also supported a lower Jackson version and threw on an incompatible one.